The code `organization_level_scoped_api_key_required` tells you that the wrong kind of key was sent to the Claude Tag API, a beta for Claude Enterprise organizations only. It arrives with status `403` and this message:

```text
this API takes a scoped API key that is bound at the organization level
```

The API accepts an Enterprise Admin API key that belongs to the organization as a whole, and what you sent isn't one. Your organization's primary owner is the person to ask for a suitable key.